**Where Claude Code keeps background session state, and how to move it**

State for the background sessions shown in Claude Code agent view (research preview) lives in the Claude Code config directory, which is `~/.claude` by default. Pointing the supervisor, the service that hosts those sessions, at another directory does more than relocate files: the result is a separate supervisor instance that has sessions of its own. The environment variable that selects the other directory is `CLAUDE_CONFIG_DIR`.